# Decision guide: which footer belongs on a Social Studies teacher plan

Anthropic's `k12-lesson-differentiation` skill, one of the agent skills included with Claude for Teachers, asks Claude to add a footer to a Social Studies teacher plan saying where its grounding came from. The choice of footer turns on one question: is the Learning Commons Knowledge Graph (KG) connector, which provides state academic standards, connected?

**The connector is connected.** Using the KG is mandatory in this case. The skill requires all queries to be made before drafting begins and labels a failure to call the connected KG a critical failure. After the standard has been retrieved, the teacher plan carries this footer, with the state in the bracketed slot:

> "Standard text retrieved from the Learning Commons KG. Prerequisite and forward standard grounding reflects [state] standards vertical alignment."

The two sentences name different origins. The wording of the standard comes from the graph. The prerequisite and forward standards come from knowledge of vertical alignment, meaning how a state's standards relate from grade to grade.

**The connector is not connected.** The skill does not stop the work. It tells Claude to go ahead from best knowledge and to attach a different footer:

> "Generated without the Learning Commons KG. Standard text, prerequisite grounding, and misconceptions reflect general best practice."

This version tells the teacher that nothing was retrieved and that three elements rest on general best practice: the standard text, the prerequisite grounding and the misconceptions.

Working from best knowledge alone is therefore the path for a missing connector only. When the KG is available, the skill expects the queries and the first footer.